**Worked example: a stylesheet that follows the `<frontend_aesthetics>` instructions**

Anthropic's sample `<frontend_aesthetics>` system prompt steers Claude toward distinctive front ends. The hand-written CSS below, for an observatory's HTML home page, shows what several of its instructions look like in practice.

```css
:root {
  --night: #0b1026;
  --horizon: #16304f;
  --signal: #ffb000;
}
body {
  background:
    radial-gradient(circle at 80% 10%, var(--horizon), transparent 55%),
    linear-gradient(var(--night), #04060f);
}
a { color: var(--signal); }
@keyframes rise { from { opacity: 0; } to { opacity: 1; } }
.reveal { animation: rise 0.6s both; }
.reveal:nth-child(2) { animation-delay: 0.15s; }
.reveal:nth-child(3) { animation-delay: 0.3s; }
```

*Color.* The main palette lives in CSS variables, which the prompt requests for consistency. Dark blue dominates and amber is the sharp accent, matching the prompt's view that this arrangement outperforms a timid, evenly distributed palette. The prompt asks Claude to commit to a cohesive aesthetic, suggests IDE themes and cultural aesthetics as inspiration, and rejects purple gradients on white backgrounds as clichéd.

*Background.* Two gradients are layered to create atmosphere and depth where a solid fill would be the default. Geometric patterns or contextual effects that suit the aesthetic would also meet the instruction.

*Motion.* The page is HTML, so the animation is CSS-only, which the prompt prioritizes. A React version would use the Motion library when available. The animation goes into one page load, with reveals staggered by `animation-delay`, because the prompt values that above scattered micro-interactions.

*Context.* A night palette belongs to an observatory. Reusing this stylesheet for a bakery would be cookie-cutter design without context-specific character, which the prompt lists among things to avoid, alongside predictable layouts and component patterns. It wants unexpected choices and variation in fonts, aesthetics, and light or dark themes.